Take a 100,000-token block of reference text that an application reuses across requests to Claude Fable 5.1. Sent as plain input at $10 per million tokens, it costs $1.00 each time. Putting it in the cache costs more up front: $1.25 at the 5-minute rate of $12.50 per million tokens, or $2.00 at the 1-hour rate of $20 per million. Each later read from the cache costs 2.5 cents, at $0.25 per million. Expensive writes and cheap reads are how prompt caching is priced on Claude Fable 5.1.